**Shadow mode**, in which a deny blocks nothing, is one of two ways to try file rules in Inference hooks (Claude Enterprise; file checks are in beta). Note your current **Mode** before switching to it. No files-only version exists, so prompts and tool calls also stop being blocked. The other way keeps your **Mode**: your AI security server returns `allow` for each file frame and logs the verdict it would have returned. With that approach, failed file frames count toward the circuit breaker, and a trip also stops prompt checks.